An `injection_location` update changes where Claude Managed Agents (beta) substitutes the secret of an environment variable vault credential: `header` covers request headers and `body` covers the request body. The fields merge individually, so the update below disables body substitution and leaves `header` as it was. A running session treats the change like a secret rotation, re-resolving credentials without a restart and using the new locations on later outbound requests. An update that would disable both locations returns a 400 error.

```json
{"injection_location": {"body": false}}
```